One prototype reconstruction by designer Holly Tang became a tool for any building after Austin Burgess, whose startup Pearl she has been helping with, scaled it end to end. The two had met a month earlier at a Code with Claude event. At the Claude Opus 4.8 Build Day hackathon they worked in stages, beginning with the Notre-Dame spire rendered at scale, and they did not finish the full cathedral in the time available. The project is Tekton, and in June 2026 the pair said they want to open-source it so museums, historians, nonprofits and governments can build on it.